**How do I back out of pending tool calls from workflow threads after `user.interrupt`? Managed Agents, Python.**

Answer each one, because in Claude Managed Agents (beta) an interrupt can leave a workflow run thread's tool calls waiting on your client. The answer depends on the call. Deny a call that asks for confirmation. For a custom tool call that was already allowed, return a result with `is_error` set to `true` and `content` text explaining why. Use the tool call event's `id` in both cases.

```python
# Call that asks for confirmation
client.beta.sessions.events.send(
    session_id,
    events=[{"type": "user.tool_confirmation",
             "tool_use_id": event.id, "result": "deny"}],
)

# Allowed custom tool call
client.beta.sessions.events.send(
    session_id,
    events=[{"type": "user.custom_tool_result",
             "custom_tool_use_id": event.id,
             "is_error": True,
             "content": [{"type": "text", "text": "Canceled by the operator."}]}],
)
```